**I found a file called `user_role.md` under `~/.claude/projects/` that I never made. What is it? Does it load every time?**

It is a topic file from Claude Code's auto memory, the notes Claude saves across sessions. Claude saves each memory in its own topic file, picks the filename itself, and lists the file in the `MEMORY.md` index for that project. The path `~/.claude/projects/<project>/memory/user_role.md` is one example, and the names you see depend on what Claude chose.

Topic files don't load at session start. Claude reads one on demand, when a related task comes up. The part that loads at startup, while auto memory is on, is the beginning of `MEMORY.md`.